`name` and `config` are the arguments that `client.beta.environments.create` takes when a TypeScript program creates a Claude Managed Agents environment. `config` sets the environment type and its networking. The call below makes a cloud environment whose networking is limited but allows package managers and MCP servers, and the returned ID starts with `env_`.

```typescript
const environment = await client.beta.environments.create({
  name: "my-dev-env",
  config: {
    type: "cloud",
    networking: { type: "limited", allow_package_managers: true, allow_mcp_servers: true },
  },
});
console.log(environment.id); // env_...
```